Claude Fable 5.2, Claude Opus 5.6, Claude Opus 4.6, Claude Sonnet 5.6 and Claude Sonnet 4.6 support interleaved thinking, or reasoning between tool calls, with available status in the Messages API on the Claude API, Amazon Bedrock (bedrock-runtime), Claude Platform on AWS and Claude Models on Google Cloud (Anthropic managed). None of the five appears for the platform named simply Amazon Bedrock, which has its own model list separate from Amazon Bedrock (bedrock-runtime).